**Changing an agent's description via Google Cloud**

With a Google Cloud project, a workspace ID and an agent ID, one curl command replaces an agent's description on Google Cloud (Anthropic managed). Leaving out `version` would apply the change unconditionally; including it makes a mismatch fail.

```bash
curl https://claude.googleapis.com/v1/projects/$ANTHROPIC_GOOGLE_CLOUD_PROJECT/locations/global/workspaces/$ANTHROPIC_GOOGLE_CLOUD_WORKSPACE_ID/invoke/v1/agents/$AGENT_ID \
    -H 'Content-Type: application/json' \
    -H 'anthropic-version: 2026-10-21' \
    -H 'anthropic-beta: managed-agents-2026-04-01' \
    -H "Authorization: Bearer $(gcloud auth application-default print-access-token)" \
    -d '{"description": "updated", "version": 1}'
```

The operation invoked is Update Agent, part of the Managed Agents beta.